**Test plan: fixtures for a Managed Agents stream parser**

Our parser consumes the server-sent events (SSE) of a Claude Managed Agents session (beta, raw HTTP). These cases define what it must handle.

**Case 1: framing.** Feed the parser this pair of lines:

```
event: agent.message
data: {"type":"agent.message","id":"sevt_...","content":[{"type":"text","text":"I'll review..."}],"processed_at":"..."}
```

Expect one event, assembled from the `event:` line and the JSON on the `data:` line, with an `id` that starts with `sevt_`.

**Case 2: text extraction.** For the same fixture, expect `I'll review...`. The parser must treat `content` as an array of `{"type": "text", "text": "..."}` blocks. Our outgoing `user.message` and `user.custom_tool_result` events use that shape too, so the same assertion applies to them. It does not apply to `user.tool_confirmation`, which carries `tool_use_id` and `result`.

**Case 3: a simple turn.** Feed `session.status_running`, then `agent.message`, then:

```
event: session.status_idle
data: {"type":"session.status_idle","id":"sevt_...","stop_reason":{"type":"end_turn"},"processed_at":"..."}
```

Expect the turn to be open after the first event, the agent's text to be collected from the second, and the turn to be closed by the third.

**Case 4: paused calls.** Run this three times, once each for `agent.tool_use`, `agent.mcp_tool_use` and `agent.custom_tool_use`, with `"evaluated_permission": "ask"` on the event. Expect each to be flagged as needing an answer, since such a call waits until the client gives one.

**Case 5: the `auto` policy.** Repeat case 4 with the tool's permission policy recorded as `auto`. Expect identical flags. The parser must not skip the check, because `auto` yields `ask` when it makes no determination, just as `always_ask` does.